**Beta errors that report an `apc_` identifier**

An identifier beginning with `apc_` in a Claude API beta error's details is a credential's identifier. Two error codes have details that include one: `credential_already_exists`, whose object is `BetaCredentialAlreadyExistsErrorDetails`, and `credential_host_in_use`, whose object is `BetaCredentialHostInUseErrorDetails`. In each of them, the Claude API's Beta reference puts the identifier in a string field called `credential_id`.

```
credential_id: string
```